**Q: So with athenahealth connected, Claude can look at my results and tell me what condition I have, right?**

No. The athenahealth (beta) marketplace listing says that Claude, linked to your medical record through the athenaPatient MCP connector, helps you understand the records you already have. In the listing's words, "it doesn't diagnose conditions or make clinical decisions, and always points you back to your care team for medical advice." Asking Claude to explain a lab result or go over a recent visit fits that role. Working out a diagnosis or making a clinical decision does not, and according to the listing, Claude refers you to your care team for medical advice.